During long planning chats, a wedding-coordination assistant collapses weeks of vendor talk into a single recap message, placed where those turns used to be, and leaves recent turns alone. The `prefix_diff.py` script shows `messages[i..j] replaced by 1 message(s)`.

On the Claude API this is `compaction_summary`, kind `blocks_replaced`. The prefix check for preserved thinking fails because the history before the recent `thinking` blocks now differs.

The fixes for `tail_kept` apply: use server-side compaction or context editing, send `drop_block` (the mode that drops failing blocks) from the compaction onward, or strip the retained thinking as a measured, recorded decision, never mid tool-round. The assistant can also move to simple compaction, sending the recap plus the new turn and replaying nothing older than the summary. Under the `compact-2026-09-04` beta, on-demand compaction is available, and retained thinking verifies behind its compaction block.